**Claude finding verification codes: a rollout timeline**

Some websites interrupt a browser task by asking for a two-step verification code. Anthropic's Claude can handle this step by looking for the code in a connected app, such as the user's email, and entering it on the site. Claude fills the code in only after the user gives their OK. The feature reached different Claude plans at different times.

**Already available by December 18, 2026.** Pro, Max, and Ultra plans had the ability to let Claude find codes at the time of the Team announcement.

**December 18, 2026.** An entry in Anthropic's Claude changelog, titled "Have Claude find verification codes on Team plans," announced that the feature was now generally available on Team plans. It arrived switched on: for a Team organization, code finding is on by default, and an admin who doesn't want it can turn it off in Organization settings.

**January 19, 2027 (scheduled).** The same changelog entry gave a later date for Enterprise customers: "On Enterprise plans, it will turn on by default on January 19, 2027." As of the December announcement, that change was still about a month away.

For a Team admin, the practical result of the December 18, 2026 release was that no action was needed to enable the feature. A visit to Organization settings was needed only to disable it.